**Queries made of jargon, numbers and set phrases**

Henrik reviews the query log of an assistant used by wind-turbine technicians. Few entries are open questions. Most are component names, work-order numbers, or a phrase copied from a control-panel message, and the meaning-based retrieval often returns nearby topics.

These queries match the strengths of BM25 (Best Match 25), a popular algorithm for lexical search, which is classic text search for exact terms. The Claude Academy course "Building with the Claude API" notes that BM25 works especially well for technical terms, IDs, and specific phrases. It weights rare, specific terms higher and prioritizes sections that actually contain them.

Henrik's next move is to chunk the maintenance documents, add the chunks to a BM25 store, and search it in parallel with the semantic search in his RAG (retrieval-augmented generation) pipeline, merging the two sets of results.